**When Claude decides to press a button on a webpage, whose machine does that click happen on?**

It happens in your environment. The browser use tool is an Anthropic-defined client toolset: Anthropic defines the tools, and the client, meaning your application, carries them out. Through `browser_toolset_20260801`, Claude can navigate, read, and interact with webpages, but it does so by asking for calls such as `left_click` or `navigate`.

Your application supplies the browser and executes every one of those calls against its own browser automation. Nothing runs on Anthropic's side, so to use the tool on the Claude API you need a browser and automation code that you operate yourself.